Committing a one-line fix and letting it roll out is the normal habit on a fintech startup's infrastructure team. This time the line is the identifier in the Argo CD install that lets Claude reach the ledger-reporting service, and the habit would cause a premature deployment.

Correcting the domain or ID of a Claude Enterprise MCP tunnel requires editing the value first and deploying it later, after any needed credentials are in place. Argo CD's automated sync deploys each edit immediately, so preparation comes before any change:

1. Turn off automated sync.
2. Write down the current value of `setup.skip`.
3. Set `setup.skip` to `false`.

Only then does the team edit `tunnel.domain` or `tunnel.id`, using the values that an Owner reads on the correct tunnel's page. Research preview tunnels need release 3.0.0 or later for this procedure.